`tool_use` and `tool_result` are two of the block types, next to `text` and `image`, that fill the content arrays of Claude API messages. Each has its own side of the conversation. A `tool_use` block, in which Claude asks for a tool to be run, belongs to an `assistant` message along with other AI-generated content. A `tool_result` block, which reports what the tool returned, belongs to a `user` message along with client content.